Analytics chat is a Claude feature for organizations on the Enterprise plan that answers plain-language questions about the organization's usage. You type a question, Claude runs the right query against your organization's data, and the reply is a chart with a short summary of what it found. It is an alternative to clicking through the tabs of the analytics dashboard or exporting data to get an answer. A request such as "Show me daily, weekly, and monthly active users" is typical.